**A saved workflow missing from `/` autocomplete**

If a saved dynamic workflow's `/<name>` command disappears from `/` autocomplete in Claude Code after an edit, look at the top of its JavaScript file for non-literal values. Variables, function calls, and spreads all trigger the removal, as in this broken example:

```javascript
export const meta = {
  name: 'audit-routes',
  description: buildDescription(),
}
```

Replacing the function call with a literal string satisfies the rule. The block at fault is `export const meta`, which should come first in the file as a plain object literal holding `name` and `description`.